Each host added to `allowed_hosts` for the sake of `web_search` or `web_fetch` becomes open to the sandbox as well. This holds in Claude Managed Agents environments with `limited` networking, where the same list applies to the session's container and to the two web tools that run on Anthropic's servers.

```json
{
  "networking": {
    "type": "limited",
    "allowed_hosts": ["news.example.com"]
  }
}
```

A developer may have listed `news.example.com` purely so that `web_fetch` can read it, but the sandbox container can now reach that host too.